**Am I right that the Systematic level in Anthropic's code modernization playbook expects complete documentation and dependency mapping, not just partial coverage?**

Yes. The example maturity model in Anthropic's code modernization playbook describes the Systematic level as one where every subroutine is documented and every dependency is mapped. Two other traits accompany that coverage. Established playbooks guide teams through common modernization patterns, with batch-to-streaming and monolith decomposition given as the examples, and automated testing ensures compatibility. Systematic ranks third among the model's four levels, one step below Optimized.